Thirty seconds is how long a monthly reporting spreadsheet took after a Texas food bank applied the Claude Fable model and Claude in Excel to it. The same spreadsheet used to occupy the data analytics manager, Stephanie Arend, for a week. This week-to-seconds result is the claim of Montgomery County Food Bank, as published in a Claude customer case study.